The team behind a library catalogue app has been pasting sample arguments into a tool's description, as a sentence like "a shelf code looks like this". The description has grown cluttered, and they would prefer to give the samples as structured data.

The Claude API has a place for this: tool input examples. In the Anthropic Go SDK the field is `InputExamples` on `anthropic.ToolParam`, and its type is `[]map[string]any`. Each map is one example input for the tool.

```go
{OfTool: &anthropic.ToolParam{
    Name:          "find_shelf",
    Description:   anthropic.String("Find a shelf by its code."),
    InputSchema:   anthropic.ToolInputSchemaParam{Properties: map[string]any{"shelf_code": map[string]any{"type": "string"}}, Required: []string{"shelf_code"}},
    InputExamples: []map[string]any{{"shelf_code": "B-204"}},
}},
```

An order lookup tool would write `InputExamples: []map[string]any{{"order_id": "A-1001"}}` in the same way. The field is not beta, so the team adds no beta header and stays out of the beta namespace.